**`evaluated_permission` is missing from my `agent.custom_tool_use` events on Bedrock. Bug?**

That's expected behavior in Claude Managed Agents on Amazon Bedrock (beta). Those events carry `evaluated_permission` only if at least one custom tool has a `permission_policy`, the setting that governs whether a call needs approval. With no policy on any custom tool, the field is absent.

Set `permission_policy` on one or more of your custom tools. The names differ by SDK language: Java and PHP use `permissionPolicy` and `evaluatedPermission`, and C# and Go use `PermissionPolicy` and `EvaluatedPermission`.